"Did I break anything?" asks a developer on a surf-forecast chatbot, whose CloudFormation deploy for the bucket that will hold Claude safety data stopped at once with an error about `Fn::Select`.

Nothing changed in AWS. When you set up customer-owned storage on Amazon S3 for Enterprise Frontier Safeguards (EFS, in beta), this immediate error means that the stack's name doesn't match `RoleDigest`, the value that appears in the role names (`anthropic-efs-<RoleDigest>-`).

Go back to the **Connect storage** dialog in the Claude Console and run its command exactly as shown, with no edits. One case differs: if the deploy was an update to a stack that has another name, keep that stack as it is and contact your Anthropic account team.